**Why did I get a demo instead of something to manipulate?**

*Q: I asked Claude to explain regression visually. It made a nice demo with the data already filled in, but I wanted to build it myself. What did I do wrong?*

The verb is the likely cause. On Claude.ai, a plain "explain" tends to produce a pre-loaded demo that you watch. Claude treats verbs of interaction as a signal to build a blank canvas that you manipulate, meaning an empty plot where you place and drag the points yourself. Rephrase with language such as "mess with," "watch what happens," or "feel why." Asking to mess with the data points and watch what happens to the line points Claude toward the hands-on version.